"Surface looks wrong" is all that a paint line operator can say about a batch of panels. She has no gauge reading, and she wonders whether a complaint that vague can go on the record.

It can. The `ncr-writeup` skill in Claude for Manufacturing writes nonconformance reports (NCRs), the formal record that something did not meet its requirement, and it prefers a measured condition where possible, such as "Hole diameter 0.512 in" over "hole too big." For a subjective finding like hers, the skill does three things. It captures the finding as observed. It sets the subjective flag on the NCR. It notes that no measurable requirement was cited. A reader of the report can then see what the operator noticed and also that no measurable limit stands behind it.